**I assumed the Superclock plugin for Claude ships with a single skill for iPhone alarms. Is that right?**

No, it includes three skills. The Superclock plugin in the Claude marketplace, which sets real iPhone alarms from a conversation, lists these:

- `superclock-alarms` handles setting, changing and removing alarms, along with timers, limits on time in apps, seeing and undoing changes, and sending feedback.
- `superclock-cannot-do` describes what Superclock cannot do, so that an assistant says so instead of pretending.
- `superclock-onboarding` covers setup: connecting Superclock and then checking that an iPhone (or, for timers, a Mac) is signed in.

The plugin also includes a connector named Superclock, which connects to `mcp.superclock.app`.